**Error endings that signal a missing server tool definition**

The Claude API error `was found without a corresponding ... block` may end with ``but no `<name>` tool was provided`` or with `is not available after the last message`. Here `<name>` is the tool's name, such as `web_search`. Either ending means the request no longer defines a server tool that is still waiting to run, one whose call has no result block. Send the same `tools` array as before, plus the same `mcp_servers` when an MCP tool is involved.